`Got: ['read:compliance_org_settings']` in a 403 from the Claude Compliance API shows that the key carries only a retired scope. Every call to the organization settings endpoint with that key fails the same way. Since Compliance Access Key scopes are immutable after creation, the key is replaced in three steps:

1. Create a new key with `read:compliance_org_data` selected.
2. Update the integration to use it.
3. Delete the old key.

Keys that already carry `read:compliance_org_data` are unaffected by the retirement.